**Q: When I ask for production data at the start of an agent build, I only need read-only access, right?**

Yes, for that particular request. In the week-one list from Anthropic's article "Don't let infrastructure slow down your agent build," production data access means read-only access to the workstream's input and output data sources. The usual owners are business unit IT or central platform infrastructure teams, so the request goes to them. What tends to slow it down is collecting approvals and sign-offs from the teams that have to agree. API access to the live systems the agent will call is a separate item on the same list, called backend access and capacity.